**`traces.enabled`**

`traces.enabled` is a boolean on a Claude API telemetry destination, an OpenTelemetry endpoint registered for an organization. It controls whether the destination receives traces. Setting it to false doesn't erase anything: the destination keeps its other settings, such as its content mode and content size limit.

```json
"traces": {
  "content_mode": "metadata_only",
  "enabled": false,
  "endpoint_url": null,
  "max_content_bytes": null
}
```